A shopper takes a free sample at the grocery store and wonders who employs the person behind the little table. According to Anthropic's customer case study, it was probably a teammate of Advantage Solutions.

Advantage Solutions is a large North American provider of retail solutions for consumer packaged goods (CPG) brands and retailers. It serves as a link between 4,000 CPG manufacturers and the retailers where their products are sold. The work happens in stores: its 60,000 frontline teammates demo products and restock shelves overnight across more than 90% of US zip codes, and that reach is why the odds favor Advantage. Anthropic profiled the company because it began deploying Claude Enterprise in 2026 to redirect manual hours toward training and customer-facing work.